Hana built a small dashboard that shows how Claude is configured in her university department's Slack channels. It has worked for weeks. Today she added a button that changes a channel's settings, and pressing it yields HTTP 403 with the error code `api_key_scope_missing`.

The beta Claude Tag API checks each request against the scopes of the API key, meaning the named permissions that the key carries. Two scopes matter:

- `read:claude_tag` is needed for a read.
- `write:claude_tag` is needed for a change.

A key that lacks the scope its request needs gets this 403, with details of type `BetaAPIKeyScopeMissingErrorDetails` that contain only the error code. Hana's dashboard had been making reads, and the new button makes a change, so the button needs a key with `write:claude_tag`.